A research preview MCP tunnel in claude.ai, a tunnel to private Model Context Protocol (MCP) servers created during the preview, can be identified from its page. The page shows a **Beta** badge or **Beta token**, or it has no **Connect tokens** section. Organizations in the research preview already have the **Tunnels** page in **Organization settings**, yet they must still ask Anthropic for access before upgrading to MCP tunnels in Claude Enterprise.